**Q: MCP SEP statuses: what's the order, and what are the dead ends?**

SEP-1850, accepted on 2025-11-28, set this progression for Model Context Protocol (MCP) proposals, known as SEPs:

```
Draft → In-Review → Accepted → Final
```

It also listed four additional terminal states: `Rejected`, `Withdrawn`, `Superseded` and `Dormant`.

`Accepted` is not the last step, because reference implementations must be complete before a SEP is marked `Final`. `Dormant` is the state that Core Maintainers may apply when a SEP has found no sponsor within six months. The sponsor, a Core Maintainer or Maintainer who champions the SEP, manages the transitions and keeps the `Status` field in the markdown file accurate.